Before a hospital network's operations team adds a new tool, its IT coordinator fills in a short intake form. Two fields are still blank for an add-on the team wants so it can work on its Tableau workbooks with Claude: who built it, and whether Anthropic has given it any mark.

Both answers appear on the listing for the Tableau plugin in the Claude marketplace, at claude.com/marketplace/plugins/tableau. The maker is given as "Made by Salesforce, Inc.", so Salesforce, Inc. goes in the first field rather than Anthropic. The listing also carries the label "Anthropic verified", which he copies into the second field in those exact words. For the form's purpose line, he notes that the plugin lets users explore Tableau content and generate or modify Tableau workbooks through the hosted Tableau MCP server.